A product manager named Sofía finds that a raw list of commit messages means little to the customers who read her app's changelog. She wants the changes sorted, worded for readers, and clear about anything that breaks existing use. The example `release-notes` skill in the claude-code-setup plugin's skills reference, a Claude Code skill that works from the commits since the last git tag, gives Claude these instructions in its `SKILL.md`:

```
Generate release notes:
1. Group commits by type (feat, fix, docs, etc.)
2. Write user-friendly descriptions
3. Highlight breaking changes
4. Format as markdown
```

The four steps match her request. Commits are grouped by type, such as feat, fix and docs. Each gets a user-friendly description, breaking changes are highlighted, and the finished notes are formatted as markdown.